Reg Monitor, a Claude Managed Agent template in Anthropic's claude-for-legal repository, is designed not to send Slack messages itself. Its orchestrator takes the `handoff_request` emitted by the `digest-writer` worker and routes it to a Slack send worker. The channel comes from the House style → Reg digest field of the team's regulatory-legal configuration. That field must be set before the first scheduled run, or the handoff will dead-letter. Teams preferring email or a Confluence page swap the handoff target in the orchestrator allowlist.